A newly hired in-house lawyer installs a privacy assistant on her laptop and immediately tries to tweak its settings, though she has never answered its setup questions.

In the privacy-legal plugin of Anthropic's claude-for-legal repository, the `/privacy-legal:customize` skill covers this case in its first step. It tells Claude to begin by reading two files, the plugin config and the shared company profile one level up:

```
~/.claude/plugins/config/claude-for-legal/privacy-legal/CLAUDE.md
~/.claude/plugins/config/claude-for-legal/company-profile.md
```

If the plugin config does not exist, or still contains `[PLACEHOLDER]` values, there is no finished profile to adjust. The skill then has Claude say: "You haven't run setup yet. Run `/privacy-legal:cold-start-interview` first — customize is for adjusting a profile you already have." The cold-start interview is the plugin's first-run setup, so she completes that before returning to customize.